# Design note: what Claude's commands can reach under a launcher's `sandbox-exec` profile

**Context.** Our corporate launcher, the program that starts Claude Code for Code sessions in Claude Desktop on 3P, wraps Claude Code in a `sandbox-exec` profile on macOS. Such a profile gives the commands that Claude runs the same access as Claude Code itself.

**Certificates.** Our gateway asks for a client certificate and uses our own certificate authority, so the launcher passes files by exporting `CLAUDE_CODE_CLIENT_CERT`, `CLAUDE_CODE_CLIENT_KEY`, and `NODE_EXTRA_CA_CERTS`. Since commands can read these files, each client certificate is for one device or user alone.

**User settings.** Commands can change the user's Claude Code settings in `~/.claude` and `~/.claude.json`.

**Temporary folder.** Files that other programs keep in the user's temporary folder are open to change by commands. Claude Desktop and macOS's developer tools use files there from outside our sandbox, so we protect those with this rule, placed after the rules that allow writes:

```text
(deny file-write* (regex #"^/private/var/folders/[^/]+/[^/]+/T/(\.?com\.anthropic\.|android-setup\.|ccd-|claude-|dxt-|hlsp-|mcpb-|xcrun_db)"))
```

**Git configuration.** The profile blocks writes to `.git/config` and `.git/hooks` and blocks moving `.git`, as Claude Code's own sandbox does; that sandbox denies other paths there too. The rules match by pattern, not by one full path. The cost is that commands running `git init`, `git clone`, `git remote add`, or `git worktree add` fail.

**Repository hooks.** A command can add a worktree hook to the repository's Claude Code settings, and Claude Desktop would run that hook outside our sandbox. We set `allowManagedHooksOnly` to `true` in Claude Code's managed settings to prevent this. The same key covers worktree hooks from a user's plugin.